Knowing that a human at Anthropic looked at your organization's content requires a record that reaches you, the customer. On Claude Platform that record travels through the Compliance API, where views of covered content by Anthropic employees appear as audit entries. The capability that produces them is called Access Transparency. It is offered to eligible customers only, so check your contract terms or ask your Anthropic account representative whether your organization qualifies.